The trade-offs of self-managed sandboxed execution, where Claude's tool-calling code runs in a container you operate, fall on both sides. It delivers safe programmatic tool calling on your own infrastructure and complete control of the execution environment. It is also complex to build and maintain, and you have to manage the infrastructure as well as inter-process communication. Use it when security is critical and Anthropic's managed solution on the Claude API doesn't meet your requirements.